# Wording an iOS test request inside a project

A request to test an iOS app from a project should state two things: what to test, and that Claude should use Remote Control to work on the Mac where the simulator runs. One example is "Using Remote Control on my Mac, build the app and run it in the simulator to check the onboarding flow." Grant access if Claude asks to work in the app's folder. You send this in a project's conversation, reached by selecting **Projects** in the **Code** tab sidebar of Claude Desktop (v19.28495.0 or later, Remote Control on) and opening or creating a project. The simulator pane is a macOS public beta.